**On-call conversation: an idle session with no error**

Two engineers operate self-hosted workers for Claude Managed Agents (beta). Their sessions attach memory stores, which the worker mounts under `/mnt/memory`.

**Priya:** A worker claimed this session moments ago. Now it's `idle`, the stop reason is `requires_action`, and there's no error event.

**Tomas:** That timing points to a mount failure. When a worker can't mount a memory store at claim time, it fails the work item and writes the reason to its own log. The session stays silent. What does the log say?

**Priya:** `cannot create the memory store's folder`, along with `the worker host must make this mount path writable`.

**Tomas:** Then the account running the worker can't create directories under `/mnt/memory`. Create that directory and `chown` it to the worker's user. This host isn't macOS, which has its own preparation steps.

**Priya:** Another host shows `something already exists at the memory store's path`. Can I just delete that directory?

**Tomas:** Check first. Another session on that filesystem might be using the path. If a worker is still running such a session, leave it, and the worker will remove the directory when it's finished. If none is, an earlier worker was killed before teardown. Remove the directory that the log line names, knowing that its unsynced edits are lost.

**Priya:** Both hosts are fixed. How do the sessions resume?

**Tomas:** Send each one a `user.interrupt` event. Its work goes back in the queue, and whichever worker claims it next tries the mount again.